In the first step of `/analyze`, a skill in Anthropic's Data Analyst plugin, Claude is told to parse the user's question and settle three things. One is the complexity level (quick answer, full analysis or formal report). Another is the data requirements, meaning which tables, metrics, dimensions and time ranges are needed. The last is the output format: a number, a table, a chart, a narrative or a combination.